**Q: I'm new to the Anthropic Terraform provider and poking around the Claude Tag channel resource. There's a block about a parent channel. I figured its ID field would be called something like `parent_channel_id`. Is that the name?**

It isn't. The block is named `slack_parent_channel`, but the field inside it is `slack_channel_id`. In the `anthropic_beta_claude_tag_slack_channel` resource, which represents a Slack channel set up for Claude Tag, that field is a read-only string containing the parent channel's identifier, and it starts with `slch_`. You will find it in the `slack_parent_channel` block under `sources.guest_policy`, `sources.instructions` and `sources.model`, for example at `sources.guest_policy.slack_parent_channel.slack_channel_id`. The enclosing block name is what tells you that the identifier refers to the parent channel.